Sofia, a paralegal, finds that Claude has stopped working for her halfway through a research task. Her firm's Owner checks the account and is puzzled: the prepaid balance still shows plenty of credits, so he considers buying more just in case.

More credits wouldn't help. The firm is on a self-serve Claude Enterprise plan, where spend limits (configured maximums on spending) operate alongside the credit balance. When a user reaches their individual limit, or the organization limit is hit, their usage stops even though credits remain. The Owner should open Organization settings > Usage, check the current spend limit status, and see whether Sofia's own limit or the organization's limit was reached. Owners can adjust limits at any time, so raising the one that was hit lets her get back to work.